**Q: Can I leave our current setup out of later eval runs in a Claude API latency search? We measured it at the start, after all.**

No, the baseline stays in every time. In the measured latency search for a Claude API workload, a pass (also called a run) runs a set of configurations over the same tasks, interleaved, and the baseline, meaning the current setup, is always among them. A configuration here is one combination of model, effort level and thinking setting. A comparison run that drops the baseline, or that gives the candidates different tasks, doesn't fit that definition.

You will also meet the term full pass. That is a pass that covers the whole eval, less any tasks set aside.